Record, send, then check is the sequence for a Claude Managed Agents client that cannot keep credentials away from scripts. The credentials at issue are an API key, a Claude API access token and a self-hosted worker's cloud credentials, each of which lets a script approve its own call. The client saves what its user answered, sends that answer to the session, and consults its own record before running a call whose `evaluated_permission` is `ask`. An allow seen only in a `user.tool_confirmation` event is not enough to run the tool.